**Q: Got `block_binding: Extra inputs are not permitted` from the Claude Messages API. So my conversation history failed validation?**

No, that error says nothing about your history. It is the 400 you currently get when a request includes `thinking.block_binding` but lacks the beta header that allows the field. The preserved-thinking check, which compares each replayed `thinking` block against the system prompt, tools and messages that preceded it, is not shown to have run by this response. Add the header:

```http
anthropic-beta: thinking-binding-controls-2026-08-01
```

Then resend with the field in place, for example `"thinking": {"type": "adaptive", "block_binding": {"prefix_mismatch_behavior": "drop_block"}}`. Don't log the earlier 400 as a break in your conversation, because it only reflects the missing header.